**Added one new subagent to a roster that's worked for months, and saving the coordinator now returns a 400. The new agent has no `inference_geo` set, which I thought was harmless.**

If the coordinator and the other members are pinned, the unset one is a mismatch. In Claude Managed Agents (beta), `model.inference_geo` pins an agent's inference geography, and pins must be uniform across a roster. Two states are valid: the coordinator and every roster member share one value, or all of them leave it unset. Anything else is a 400 validation error.

Give the new agent the same value as the rest, or unset the pin on all of them. The check runs at two points: when the agent is saved, and when a `model` override at session creation changes any of the pins. A roster that saved cleanly can therefore still fail when a session is created.